A tech lead sent only a handful of messages in Claude Code today, but several of them fanned work out to helpers that searched, tested, and reviewed code in parallel. His usage looks like a far busier day.

The main conversation is only one source of requests. Every subagent sends its own requests on top of the main conversation's, and so does every agent that a dynamic workflow spawns. In an agent team, where multiple Claude Code instances each have their own context window, each teammate sends its own requests while it works.

To see how much comes from subagents, he can check the attribution breakdown, which shows the subagent share. If it is large, he can choose a smaller model for a subagent or run every subagent on one model.